A developer on an esports statistics site lets Claude script queries against a match database. She is writing the handler that sends rows back and is unsure whether Claude's script will see a Python list or plain text.

In programmatic tool calling on the Claude API, where Claude's Python code calls your tools through the code execution tool (`code_execution_20260120` or later), the shape is fixed. Each tool function takes a single dict of arguments. It returns a string, namely the text of the `tool_result` that your application sends back. When Claude's code needs structured data, it parses that string:

```python
rows = json.loads(await query_database({"sql": "<sql>"}))
```

Here `{"sql": "<sql>"}` is the one dict argument, and `json.loads` turns the returned text into rows. If her handler puts the match rows into the `tool_result` as JSON text, this line can parse them.